Ingrid keeps test questions for her HR directory tools in a spreadsheet and wants to load them into the Claude Cookbook "Tool evaluation" notebook (published September 10, 2025; Python, `claude-sonnet-4-6`). After her first conversion, fewer tasks load than she wrote.

The notebook reads XML. Its `parse_evaluation_file` function finds every `<task>` element with `root.findall(".//task")` and keeps a task only when it has both a `<prompt>` child and a `<response>` child, which holds the expected answer. Surrounding whitespace is stripped from both. A complete task looks like this:

```xml
<task>
  <prompt>How many people work in the Oslo office?</prompt>
  <response>18</response>
</task>
```

Ingrid's missing tasks lacked one of the two children. Parsing uses `xml.etree.ElementTree` and assumes a trusted local file. If parsing fails, the function prints the error and returns an empty list, so zero loaded tasks can mean malformed XML.